**`"resource_details":null` in a leaf**

`"resource_details":null` is what a leaf contains when the served Access Transparency event has no `resource_details` or serves it as `null`. A leaf is the entry for one event in the beta transparency log read through the Claude Compliance API. The case is common, because many access events carry no `resource_details`. The same rule covers `actor`: an omitted or `null` object is stored as one `null` for the entire value.

```text
correct:   "resource_details":null
incorrect: "resource_details":{"id":null,"parent":null,"type":null}
```